# Code review: porting a telemetry destination update to Claude Platform on AWS

**Submitted change.** A curl script that called the Claude API's beta Update a Telemetry Destination operation (it edits an organization's OTLP/HTTP span-export target) at `api.anthropic.com` was moved to Claude Platform on AWS by swapping only the hostname:

```bash
curl https://aws-external-anthropic.$AWS_REGION.api.aws/v1/organizations/telemetry_destinations/$DESTINATION_ID \
    -H 'Content-Type: application/json' \
    -H 'anthropic-version: 2026-10-21' \
    -H "Authorization: Bearer $ANTHROPIC_API_KEY" \
    -d '{}'
```

**Comment 1: authentication.** The Bearer line is the direct API's method. On Claude Platform on AWS, curl signs the request with AWS SigV4. Replace the line with `--aws-sigv4`, using the service name `aws-external-anthropic`, and pass the access key ID and secret access key, joined by a colon, to `--user`.

**Comment 2: session token.** The AWS pattern also carries `$AWS_SESSION_TOKEN`, in the header `x-amz-security-token`. The script omits it.

**Comment 3: workspace.** Add `anthropic-workspace-id` with the value `$ANTHROPIC_AWS_WORKSPACE_ID`. It is easy to miss in a port, because neither the direct Claude API example nor the Google Cloud example of this call sends it.

**Comment 4: body.** An update must send at least one field, so `{}` cannot ship as it is.

**Pattern to follow,** with the body still to be filled in:

```bash
curl https://aws-external-anthropic.$AWS_REGION.api.aws/v1/organizations/telemetry_destinations/$DESTINATION_ID \
    -H 'Content-Type: application/json' \
    -H 'anthropic-version: 2026-10-21' \
    --aws-sigv4 "aws:amz:$AWS_REGION:aws-external-anthropic" \
    --user "$AWS_ACCESS_KEY_ID:$AWS_SECRET_ACCESS_KEY" \
    -H "x-amz-security-token: $AWS_SESSION_TOKEN" \
    -H "anthropic-workspace-id: $ANTHROPIC_AWS_WORKSPACE_ID" \
    -d '{}'
```

If the body ends up setting a value in `headers`, it must include `endpoint_url` too; the current URL is accepted.